**Q: Who does the final visual polish at DoorDash now that designers can code?**

Co-founder Andy Fang favors a handoff in which the designer does it. Historically, he told Claude Code creator Boris Cherny, an engineer had to spend a lot of time getting a design pixel perfect. If engineers can instead bring a feature to a workable state and pass it to a designer who reaches pixel perfect self-sufficiently, Fang considers that "really powerful." He tied this to something DoorDash has generally found to be true: the more self-sufficient a team or an individual is, the faster it can move. Fang said DoorDash pushes that philosophy when encouraging people to be more AI forward.